One CA certificate, PEM format, no private key, and no second CA: those are the content rules for the file that teaches Claude Enterprise MCP tunnel images to trust your forward proxy. CA stands for certificate authority, and the one to include is the forward proxy's own. Start from an empty directory, and save the certificate there under the name `forward-proxy-ca.crt`.